**What does `/standup` do in Anthropic's Engineering plugin?**

It writes your standup update for you. The `/standup` skill is part of the Engineering plugin in Anthropic's `knowledge-work-plugins` GitHub repository, where it is defined in the file `engineering/skills/standup/SKILL.md`. Its job is to pull together your recent activity across the tools you use and turn it into a standup update. The plugin's README describes that activity as commits, pull requests, tickets and chat. The Engineering plugin was designed primarily for Cowork, Anthropic's agentic desktop application, and it also works in Claude Code.